Daniel is designing a new inventory agent that will call a Model Context Protocol (MCP) server with nobody signed in. He has no older system to match, and he wants to know which way of proving the agent's identity the protocol's designers preferred.

For the OAuth client credentials flow, which covers machine-to-machine access, the MCP proposal SEP-1046 (created 2025-07-23) marked JWT Assertions as per RFC 7523 as RECOMMENDED. They are an asymmetric method, and the recommendation followed the patterns established by OAuth 2.1. Client secrets via HTTP Basic authentication were allowed too. One caveat affects Daniel's plan: SEP-1046 did not specify how to populate the JWT contents or how to discover the client's JWKS URI for validation. He should look to the current MCP specification for authoritative requirements, since the Final proposal does not reflect later changes.